**Recording a task, its inputs and its success criteria for a Skill**

A test of an Agent Skill has to say which Skill is loaded, what Claude is asked to do, which files it receives and what counts as success. Anthropic's best practices capture these in a data-driven JSON object with a simple testing rubric. The version below keeps the Skill, task and file from Anthropic's example and shortens the rubric:

```json
{
  "skills": ["pdf-processing"],
  "query": "Extract all text from this PDF file and save it to output.txt",
  "files": ["test-files/document.pdf"],
  "expected_behavior": [
    "No page of the PDF is skipped during text extraction",
    "The text ends up in output.txt in readable form"
  ]
}
```

The success statements go in the `expected_behavior` array, alongside `skills`, `query` and `files`. No built-in mechanism currently runs such evaluations.